**Clicking a row in a virtualized table**

A long table built as a virtualized list may give Claude no stable handle for the row it needs. In that case Claude, running on a supported model such as Claude Opus 5, switches to taking screenshots and clicking by coordinates. Canvas-rendered interfaces and pages that re-render on scroll can lead to the same switch. The cause is that element references (identifiers like `ref_3`) in the browser use tool, `browser_toolset_20260801`, are provided on a best-effort basis.